`MessageParam` no longer describes any object in the Claude API PHP SDK for API version `2026-10-21`. A check with `instanceof MessageParam` evaluates to false, and a parameter type or return type that names `MessageParam` makes PHP throw a `TypeError`. Messages are instances of one class per role, so type declarations list those three classes.

```php
// Before
function send(MessageParam $message): void {}

// After
function send(UserMessageParam|AssistantMessageParam|SystemMessageParam $message): void {}
```